# How to set a spend baseline before moving to unified Claude

Unified Claude combines chat and Claude Cowork so that both kinds of work can happen in one conversation. A Claude Enterprise account already holds usage and spend data from how members work today, and that data can serve as a baseline for tracking how spend changes after the move.

**Before you start.** You need a Claude Enterprise organization on usage-based billing and the Owner or Primary Owner role. Either role can reach all analytics and change spend controls. The exception is the Analytics API, which only the Primary Owner can switch on and create a key for. The steps below don't need it.

1. **Record the totals.** Open the Analytics dashboard, which displays your organization's usage and spend. Note total spend and spend by model for the month, quarter, or year.
2. **Export the detail.** From the same dashboard, export the spend report, a CSV covering a period you select. The export reaches back 90 days at most. One row represents one member's use of one model and lists the product, requests, tokens, and spend.
3. **Check limits.** Go to Organization settings and open the Usage page, where each member's spend appears beside their spend limit.
4. **Keep the results.** Save these figures as your starting point. After members move to unified Claude, look at the same views again and compare.

The data can be read in Analytics and on the Usage page, and it can also be brought into your organization's own tools if you would rather compare periods there.